**Exit code 2 and `"decision": "block"` in `ElicitationResult` hooks**

Exit code 2 and a top-level `"decision": "block"` each block a user's response to an MCP server's request for input from a Claude Code `ElicitationResult` hook, as `"action": "decline"` does. With exit code 2, a `hookSpecificOutput` printed by the same hook is ignored. A top-level block overrides an `action` in the same output. From v2.1.105 until the fix in v2.1.284, Claude Code ignored a top-level `decision` from both `Elicitation` and `ElicitationResult` hooks.

```json
{"decision": "block"}
```